**`claude -p` for exercising one MCP tool**

`claude -p` is the Claude Code command that sends one prompt and prints the answer. Paired with `--allowedTools`, it can exercise a single tool on an MCP server, here the public `list_products` tool on a server that was added under the name `authtest`:

```bash
claude -p "List the products from the authtest server." --allowedTools mcp__authtest__list_products
```

On a server with lazy authentication, where only protected tools require sign-in, Claude reports the products and no sign-in prompt appears.